**Troubleshooting memory stores in Managed Agents self-hosted sandboxes**

On a self-hosted environment, the SDK worker (`EnvironmentWorker` in Python, TypeScript or Go) downloads each attached memory store to `/mnt/memory/<store-name>/` and syncs it on an interval. Anthropic continues to host the store and its version history. The downloaded working copy is the operator's for as long as the session lasts. Self-hosted sessions on Claude Platform on AWS and on Claude Models on Google Cloud (Anthropic managed) cannot use memory stores at all.

**Symptom: the agent reads altered content from a `read_only` store.**
The `read_only` setting blocks uploads. It does nothing to the files on local disk, so a `bash` command can edit them. Later tool calls in the same session then see the edited text, and they keep seeing it until the store next changes that memory. If the agent must not change even its local view, either disable `bash` or mount the path read-only.

**Symptom: memory files remain on disk after a session is gone.**
The worker removes the working copy as part of teardown. A worker that was killed never reaches that step, and the files under `/mnt/memory/` stay where they were. Check whether the process was killed, and clear the leftover directory yourself.

**Symptom: one session can see another session's memory files.**
When sessions share a filesystem, permissions and isolation between them are up to you. Set file permissions to separate them, or keep the sessions off a common filesystem.